**Q: I work in a mixed Java and Kotlin codebase. Can a single Claude Code plugin give Claude type errors for both?**

You need two, because every code intelligence plugin in Claude Code connects to a language server for its own language.

Java uses the `jdtls-lsp` plugin, whose binary is `jdtls` from Eclipse JDT.LS. Kotlin uses the `kotlin-lsp` plugin, and its binary has the same name, `kotlin-lsp`, available from JetBrains' Homebrew tap.

After both binaries are installed and on your `PATH`, enter these commands at the Claude Code prompt in a terminal session:

```
/plugin install jdtls-lsp@claude-plugins-official
/plugin install kotlin-lsp@claude-plugins-official
```

Cloud sessions don't start plugin language servers, so neither plugin gives diagnostics there.